Seeing how users, groups, permissions and data resources relate to one another is the purpose of one skill in BigID's plugin for Claude. The skill presents those relationships as an interactive access graph, and its input is BigID Access Intelligence (ACI) data. On the Claude marketplace page for the BigID plugin, this skill is named `bigid-access-graph`.